**One wake-up pattern in TypeScript and Go**

Webhook-driven wake for a Claude Managed Agents self-hosted sandbox, where tools execute on your infrastructure, follows a fixed order. You subscribe a webhook to `session.status_run_started`, verify what is delivered, use a poller to drain the work queue, and give each claimed item to the item handler. The SDKs differ in spelling.

In the TypeScript SDK's beta interface, three calls cover verification, polling and handling:

```typescript
client.beta.webhooks.unwrap(body, {headers})

client.beta.environments.work.poller({environmentId, environmentKey, blockMs: null, reclaimOlderThanMs: 2000, drain: true, autoStop: false})

client.beta.environments.work.worker({workdir}).handleItem({workId, environmentId, sessionId, environmentKey, workSecret: work.secret})
```

Go offers no `RunOne` shortcut. You build a poller with `environments.NewWorkPoller`, advance it with `poller.Next()`, and call `HandleItem` once for every item. Fields written without a value below are shorthand for your own environment ID and key.

```go
environments.NewWorkPoller(ctx, client, environments.WorkPollerOptions{EnvironmentID, EnvironmentKey, BlockMs: param.Null[int64](), ReclaimOlderThanMs: param.NewOpt[int64](2000), Drain: true, AutoStop: param.NewOpt(false)})

worker.HandleItem(ctx, environments.HandleItemOptions{WorkID: item.ID, EnvironmentID: item.EnvironmentID, SessionID: item.Data.ID, EnvironmentKey, WorkSecret: item.Secret})
```

The options line up one to one. TypeScript's `blockMs: null` becomes `param.Null[int64]()` in Go, `reclaimOlderThanMs: 2000` becomes `param.NewOpt[int64](2000)`, and `autoStop: false` becomes `param.NewOpt(false)`. Both languages disable auto-stop for the same reason: the item handler is the component that force-stops the work item. The secret travels as `work.secret` in TypeScript and `item.Secret` in Go.